**I just stood up a self-hosted Claude Managed Agents server and the Files API doesn't work. Shouldn't it be on out of the box?**

No, it stays off until you tell the server where to keep file contents. That choice is `files.store.backend` (`CMA_FILES__STORE__BACKEND`), which has no default. It takes one of four values: `azure`, `gcs`, `s3`, or `directory`.

Your deployment decides which values are open to you. The `azure`, `gcs`, and `s3` backends work only when the server runs with `store.backend: postgres`. The `directory` backend is meant for servers on a single host. Put the setting in the server's YAML settings file, add the location settings for the backend you picked, and restart the servers.